**Q: How long does one poll of a self-hosted Managed Agents work queue wait if I leave everything at defaults, and can I shorten it to a quarter second?**

Left alone, the SDK work poller holds each request as a 999ms long-poll. When a poll returns, the helper polls again automatically, so you don't schedule the next one.

A quarter second is allowed: set `block_ms` to `250` in Python. TypeScript calls the option `blockMs` and Go calls it `BlockMs`. The value is in milliseconds and must fall between 1 and 999, which makes the default the longest wait available. A null value (`None` in Python) gives a non-blocking check instead. Claude Managed Agents is in beta on the Claude API and Claude Platform on AWS (`managed-agents-2026-04-01`).